Rogo, which operates an AI platform for investment banks, private equity firms and other financial firms, keeps its eval under continual upkeep. It adds tasks that prove each new capability its product gains, and it retires the tasks that every model now passes. Alex Wang, Applied AI at Rogo, summed up the approach: "Treat the eval as a product, not a one-time report."